**Finding out how many tokens a Message contains in the Claude API**

When a developer working with the Claude Messages API wants the number of tokens in a Message, a dedicated endpoint does the counting. Its path is the Messages path, `/v1/messages`, with `/count_tokens` added to the end, and it is called with POST. Anthropic names the operation "Count tokens in a Message":

```
POST /v1/messages/count_tokens
```